An analyst comparing two software vendors notices that one boasts of the most capable AI in its market, while the other mostly talks about careful engineering. She wants to judge which is better prepared as AI agents spread and attackers gain AI tools.

According to Anthropic's guide "Zero Trust for AI Agents", the organizations best positioned for this shift will not necessarily be the ones with the most advanced AI. The guide points to two other traits. One is fundamentals strong enough that AI-assisted scanning finds fewer bugs in the first place. The other is agent deployments that "were architected for breach from day one." Following the guide, the analyst would ask each vendor how strong its basics are and whether its agents were designed from the start with a breach in mind, instead of ranking them only by how advanced their AI is.